An IT helpdesk agent on Claude Sonnet 5.5 carries a large tool catalog, much of it marked `defer_loading`. Mid-conversation, a deployment rewords the description of a printer-reset tool that this chat has never touched. The developer asks whether the conversation's earlier reasoning is now invalid.

Under preserved thinking, which Sonnet 5.5 has, the Claude API checks replayed `thinking` blocks against the system prompt, tools and messages that produced them. That check disregards a `defer_loading` tool until something names it: a tool result, a tool-search result, or a `tool_addition`. The printer tool has appeared in none of these, so the rewording is no edit for this conversation.

The exemption ends once one of the three names the tool. From then on its definition is part of the comparison, and the agent should send it unchanged.